At a shipping-insurance broker, the claims-triage agents name `claude-opus-5-6`, but the company's Microsoft Foundry deployment of that model is called `team-a-opus`. The developer is writing the settings for a self-hosted Claude Managed Agents server and needs both the resource and the name mismatch handled.

```yaml
inference:
  provider: foundry
  foundry:
    resource: my-resource
  model_id_overrides:
    claude-opus-5-6: team-a-opus
```

`resource` is the Foundry resource's name, the first part of the hostname `<resource>.services.ai.azure.com`. The override matters because every request to Foundry names a deployment, and the server sends the model ID as that deployment name. Without the mapping it would ask for a deployment called `claude-opus-5-6`. Had the deployment carried that name, the `model_id_overrides` lines could stay out.